Claude for Financial Services includes specialized training and support designed for financial professionals, in four parts. There is a six-week implementation program with FSI-specific training. There is technical setup assistance for configuring Model Context Protocol (MCP) servers. Customers also get best practices guidance for financial analysis workflows, along with ongoing support for integration management and optimization.